The drift-testing skill is one of the skills in the Swagger Contract Testing plugin, available in the Claude marketplace. It verifies API implementations against OpenAPI specifications, and it does so using the Drift CLI, a command-line tool. The skill catches spec drift and supports Bi-Directional Contract Testing (BDCT). One of its triggers is a user mentioning Drift.